**`context_window.total_input_tokens`, `total_output_tokens` and `current_usage`**

`context_window.total_input_tokens` and `context_window.total_output_tokens` tell a Claude Code status line script how many tokens are currently in the context window, taken from the most recent API response. The input count includes cache reads and cache writes. `context_window.current_usage` holds the token counts from the last API call. All three arrive in the JSON on the script's stdin.

```json
{
  "context_window": {
    "total_input_tokens": 15500,
    "total_output_tokens": 1200,
    "current_usage": {
      "input_tokens": 8500,
      "output_tokens": 1200,
      "cache_creation_input_tokens": 5000,
      "cache_read_input_tokens": 2000
    }
  }
}
```